To have usage credits replenished automatically on self-serve Claude Enterprise, an organization that pays by ACH bank transfer can add a credit card to its account. ACH still works for buying credits, although those credits arrive only after the payment settles, but it doesn't support automatic replenishment. The card is what makes it possible to set up that feature, which is named auto-reload for credits.